A DevOps contractor setting up usage tracking for a marketing agency plans to paste in the log server's raw IP address with a login embedded in the URL, as he does for quick tests. The agency's Cowork sessions run in the cloud, and Cowork monitoring (Team and Enterprise plans) sends no cloud-session events to such an address.

For cloud sessions, the OpenTelemetry collector URL in the **OTLP endpoint** field must meet these requirements, among others:

- It starts with `https://`.
- It contains no username or password.
- It uses a hostname, not an IP address.
- The hostname uses only the letters a to z, digits, hyphens, and dots.
- The hostname resolves in public DNS, and only to public IP addresses.

He gives the collector a public hostname shaped like `https://collector.example.com`, enters it in **Organization settings > Data and privacy**, and moves authentication to **OTLP headers**.